**Worked Example: Matching Quartr's Stated Content to Its Tool Names**

An analyst who follows a public company's earnings reads Quartr's listing in the Claude marketplace and wants to see how the content described there lines up with the tools named there. She compares the two lists by their wording.

She starts with the content. According to the listing, Quartr gives access to earnings calls, both live and historical, along with transcripts that include speaker identification, slide presentations, filings, reports and event summaries. The stated coverage is public companies across 65+ markets.

Her first match is the word "event." The phrase "event summaries" corresponds closely to the tool name `get_event_summary`. Three more tools share that subject: `list_events`, `get_event` and `list_event_types`. That makes four event tools in all.

Next she looks for "live" and "transcript." Both words appear in a single tool name, `read_live_transcript`.

Slide presentations, filings and reports do not appear by name among the tools. She finds instead four tools named for documents in general: `list_documents`, `read_document`, `search_documents` and `get_document_summary`. Together with `read_live_transcript`, they form a group of five document and transcript tools.

Finally, she notices that the word "summary" occurs twice in the tool list, once for documents (`get_document_summary`) and once for events (`get_event_summary`). Her notes end with nine tool names, four for events and five for documents and transcripts, set beside the six content types that Quartr claims to offer.